Reconstructing what actually happened on a laptop during a Claude Code or Cowork session is beyond what Anthropic's Compliance API provides. What can be reviewed is the exchange with Claude: prompts delivered as `text` blocks, text-only assistant output, and tool calls and results. Claude's thinking blocks are excluded. The same kinds of data are available for sessions in the cloud. These records are the local and remote session transcripts.